**Any numbers on letting Claude trim its own tool outputs?**

Anthropic reported one in its April 2026 article on agent harness design. On BrowseComp, a benchmark that tests the ability of agents to browse the web, giving Opus 4.6 the ability to filter its own tool outputs brought accuracy from 45.3% to 61.6%.

The figure supported a pattern in which Claude gets a code execution tool and writes code to decide which tool results to pass through, filter or pipe onward, so that only the code's output reaches its context window. Anthropic presented the BrowseComp result as an example of strong performance on non-coding evals using this pattern.